**What to pass as `files` when versioning a custom skill**

Suppose a single script changed in a custom skill for Claude, for instance `interpret_ratios.py` in the folder `analyzing-financial-statements`. The Claude Cookbook's custom skills notebook still builds the upload from the folder's path rather than from the changed script. In the Anthropic Python SDK, `client.skills.versions.create` receives this upload through its `files` parameter, and the helper that turns a skill directory path into that value is `files_from_dir`, available from `anthropic.lib`.

```python
from anthropic.lib import files_from_dir

client.skills.versions.create(
    skill_id=skill_id,
    files=files_from_dir(skill_path),  # skill_path is the directory
)
```